**Turning a Slack message into a valid session title**

Text that arrives from Slack may be long, and it sometimes carries Unicode control or format characters that Slack added. Neither suits a Claude Managed Agents session title, which, per the Claude Cookbook's Slack data analyst bot, may hold at most 80 characters and none of those control or format characters. The Python bot filters the question through `isprintable()` and cuts the result with `[:80]`, then supplies the cleaned string as `title` to `client.beta.sessions.create`.

```python
session = client.beta.sessions.create(
    environment_id=ANALYST_ENV_ID,
    agent={"type": "agent", **ANALYST_AGENT},
    resources=resources,
    title="".join(c for c in question if c.isprintable())[:80],
    metadata={"slack_channel": channel, "slack_thread_ts": thread_ts},
)
```